# Troubleshooting: a role restriction in Claude Tag seems not to work

**Applies to:** Claude Tag (Claude in Slack) on the Enterprise plan, where the **Claude Tag in Slack** capability on a role controls who may use Claude.

**Symptom:** A member was given a custom role with the capability off, yet Claude still acts on their requests.

**Check the toggle.** Open the **Advanced** tab of **Claude's access > Channels > Slack** and look under **Access**. If **Restrict to roles with Claude Tag access** is off, role capabilities are ignored and every member can use Claude.

**Check for another grant.** A member in several groups retains access when any one of their roles grants the capability. Built-in roles such as User, Owner, and Primary owner always grant it, so only a custom role lacking it can block someone.

**Check the pairing on Enterprise Grid.** Each workspace in a Slack Enterprise Grid obeys the access settings of whichever Claude organization it is paired to. The restriction may have been set in a different organization from the one paired with the member's workspace. A channel shared between workspaces paired to different organizations is a separate case.

**Signs that the restriction is working:**

- An @-mention or DM from the member is not acted on. They get a notice visible only to them, which says their role doesn't allow Claude Tag and tells them to ask their admin for access.
- In channels where Claude answers untagged messages, the member's posts never set off a reply.
- In a thread begun by an allowed member, the restricted member's replies arrive flagged as coming from someone who can't use Claude. Claude may read them as context without acting on them, so a reply that reflects their words does not show a failed restriction.